When Claude analyzes data with the Claude API's code execution tool, which lets it run code in an isolated sandbox, the reply mixes explanation, actions and results in interleaved blocks. A developer who logs a run therefore looks in different places for different things. For the action Claude is taking, the relevant block type is `server_tool_use`. For Claude's own account of the work in words, the block type is `text`. Tool result blocks appear among these and report the outcomes.